# What happens to each omitted setting on a Claude Tag Slack channel

The Terraform resource `anthropic_beta_claude_tag_slack_channel`, from Anthropic's public beta provider, has a required `settings` argument for the channel's own Claude Tag settings. Leaving a setting out of it does not have the same effect in every case. The comparison matters most on a first apply, because the resource takes over a channel that is already set up, and the plan for that apply does not list the stored values it will clear.

| Setting left out | Outcome for the stored value |
|---|---|
| `enabled` | Cleared |
| `instructions` | Cleared |
| `model` | Cleared |
| `environment_id` | Cleared, unless it names a restricted runner pool, which the API refuses to clear |
| `guest_policy` | Cleared, though the API can refuse |
| `reply_mode` | Kept as it is |

"Cleared" means that the setting becomes inherited and that its previous value cannot be brought back. `reply_mode`, which controls how Claude takes part in the channel, is the single exception: omitting it leaves the current value untouched.

The two refusals differ in certainty. The API refuses to clear an `environment_id` naming a restricted runner pool, whereas it only may refuse to clear `guest_policy`. Either refusal makes the apply fail with nothing changed, and adding the stored value to `settings` resolves it.

Because the `guest_policy` refusal is not guaranteed, an omitted policy can really be removed. That setting decides what Claude does while a Slack guest is in the channel, and clearing a `restrict` value can allow Claude to answer there while the guest is present.